Priya, a backend engineer, has two network failures in one afternoon. A download that Claude Code runs can't connect to its server, and later a database client can't connect either. Both ran under Bash sandboxing, which limits the hosts (websites or servers) that Claude's shell commands can reach.

When a sandboxed command can't connect to a host, Claude Code users have two things to check:

1. Whether the host was allowed. Hosts are added in the `sandbox.network.allowedDomains` list.
2. Whether the program that the command runs uses the sandbox network proxy.

The second check explains failures that persist for an allowed host. Plain `ssh`, `dig`, and most database drivers ignore the proxy, so their connections to allowed hosts fail with errors such as `Network is unreachable`, `Could not resolve host`, or `Operation not permitted`.